Which models translate and which review during a rule stress test is settled earlier, in the Model plan signed off at the feasibility gate. Those two choices fill `[implementer model]` and `[reviewer model]`. Three more values complete the set: the file count `[3]`, the `[target language]` and the `[target formatter]`. Together these are the placeholders of the "Stress-test the rules" prompt, `prompts/03-stress-test.md`, in Anthropic's Claude Code Migration Kit.